**/performance-review in Claude Cowork**

`/performance-review` is a skill that ships with the Human Resources plugin for Claude Cowork. It structures a performance review with three parts: a self-assessment, a manager template and calibration prep. The skill arrives already set up to gather a report's work for the review period and to draft the review against the manager's framework. It serves as a starting point that a manager can customize further.